Sofia, a network engineer, built her firewall rules for Claude Desktop from a list that she exported in the autumn. Staff now want Claude to read the contents of their Microsoft 365 files, and she needs to know whether her rules cover the hosts involved. The company runs a third-party (3P) deployment.

Her export predates a change in Claude Desktop v18.57950.1 (2026-12-08). That release changed the Setup window's firewall allowlist for the built-in Microsoft 365 connector to include `*.svc.ms` and the SharePoint domains of the organization's cloud, which is where file content comes from. The instruction to administrators had two steps: export the list again, then add the new rows to the firewall or proxy. Sofia should take a fresh export from the Setup window and add those rows.